An advertising rule that cannot be confirmed as current should be flagged for an attorney to verify, never stated as settled law. That instruction accompanies a research step that comes before marketing copy is cleared: find the standards now in force for the relevant jurisdictions and media, which may include the FTC, NAD, state UDAP regimes, platform policies and regulators of healthcare, financial or children's products, and cite primary sources with pinpoint references. Both directions to Claude come from `marketing-claims-review`, a skill in the product-legal plugin of Anthropic's claude-for-legal repository.